Hands-free conversation was added to Claude's voice mode earlier in 2026, ahead of the update that Anthropic announced on July 23 of that year. Anthropic reports that the addition changed how people used voice mode. They went beyond quick questions and began working through real business problems, speaking instead of typing, across longer sessions. At that time voice mode still ran only on Claude Haiku.